Ingrid, a finance manager, notices that the legal team's post-closing records include the dates of milestone-linked payments under the acquisition. She asks whether legal is now also monitoring progress toward those milestones, so that she can drop her own monitoring.

She should keep it. The integration-management skill in Anthropic's corporate-legal plugin says that it does not track earn-out performance. Earn-out milestones and payment dates do appear in its tracker, `integration-tracker.yaml`, but only as reference dates, with the owner set to finance. The skill gives its reason in one sentence: "The business drives the numbers."

The entries Ingrid saw therefore tell the legal team when a milestone or payment falls and name finance as responsible. They do not show whether the acquired business is on course to reach the milestone.